`users.csv` is the input for bulk per-user config of the Claude Office add-in. Its first column is the user's UPN, the remaining headers are extension attribute keys, and an empty cell skips that attribute for that user:

```
upn,gateway_token,gcp_region
alice@acme.com,sk-live-aaa,
bob@acme.com,sk-live-bbb,europe-west4
carol@acme.com,,europe-west4
```

A script sends one Microsoft Graph PATCH per user and non-empty key. On macOS/Linux it is `apply.sh`, run with `bash apply.sh` because its `read -a` array syntax is bash-only and breaks when pasted into zsh. On Windows it is `apply.ps1`, which uses `Import-Csv` and runs as `.\apply.ps1` in PowerShell.